A trivia-question generator for pub quizzes got its approval email this morning, and the team is debating how to tell that the setup works. One person suggests flipping all customers over and watching for complaints.

Claude Platform has a safer check for a whole-application Enterprise Frontier Safeguards (EFS) setup, where one user profile covers an application whose operator answered No about end users and holds the key and bucket. Send test requests, then look in your bucket. The sign to check for is new objects appearing there.

Timing is part of the procedure. The test requests go out after the user profile is approved and before any real traffic, so the team is in the right window now. Like all requests on this path, they carry the profile's ID in the `anthropic-user-profile-id` header and go through the workspace with EFS on.